**MCP auth is already hard to get right. Doesn't a third registration method make the mess worse?**

It could, and SEP-991 (the Model Context Protocol proposal created 2025-07-07) said so openly. Adding OAuth Client ID Metadata Documents, where a client is identified by an HTTPS URL to its JSON metadata, creates another branch alongside pre-registration and Dynamic Client Registration. More complexity could mean fewer developers implement the specification successfully, which would hurt compatibility. The intended offset is simplicity for authorization server and resource server developers, who get a clearer mechanism for trusting redirect URIs and less operational overhead. The authors added that the proposal should be adopted only if it was believed to be clearly the better option.